**How an application reports text editor tool failures to Claude**

The text editor tool, named `str_replace_based_edit_tool`, is a client-side tool in the Claude API. Claude requests a command such as `view`, `str_replace`, `create` or `insert` in a `tool_use` block, and your application carries it out in your own environment. Because the application touches the files, it is also the party that discovers failures and has to describe them.

A failure report travels the same way as a success. The application sends a message with the `user` role that contains a `tool_result` block. That block has the `tool_use_id` of the call that failed, a descriptive error string in `content`, and the flag `"is_error": true`.

The missing file is the simplest case. When Claude tries to view or modify a file that doesn't exist, the reply looks like this:

```json
{
  "role": "user",
  "content": [
    {
      "type": "tool_result",
      "tool_use_id": "toolu_01A09q90qw90lq917835lq9",
      "content": "Error: File not found",
      "is_error": true
    }
  ]
}
```

Permission problems use the identical envelope with different text. They can arise while creating, reading or modifying a file, and a suitable message for a blocked write is "Error: Permission denied. Cannot write to file."

A third example comes from `str_replace`, the command that swaps one piece of text (`old_str`) for another (`new_str`). If the requested text appears nowhere in the file, the application again sets `is_error` to `true` and sends wording such as "Error: No match found for replacement. Please check your text and try again."

Across all three cases, the role, block type and flag stay constant. The `tool_use_id` follows the call being answered, and the `content` string states what went wrong.